**How the judge tests a step and commissions extra queries in math-proof `siege`**

After the rounds of `/math-proof:siege` (a skill in the math-proof Claude Code plugin), the judge sub-agent writes `DIR/proof.md` in the run directory DIR. When a step looks doubtful, the briefs give it two tools.

1. **Compute first where computation can decide.** The DRAFT BRIEF calls for python3 whenever a concrete calculation would confirm or kill a step: trying a candidate identity on examples, verifying a constant, or testing a claimed counterexample numerically. Its motto is "Checking beats believing."

2. **Decide whether a deep-reasoning query is warranted.** In the draft step and in each refine step, the judge may write targeted queries aimed at a load-bearing point.

3. **Name the file and respect the limits.** Each query takes the next unused name of the form `DIR/extra_q{k}.md`. A single step may write at most 3, and none may be written once `DIR/extra_q10.md` exists.

4. **Make the query self-contained.** The engine (the worker that answers it) sees only that file followed by the problem statement. Any result the query builds on therefore goes inline. The problem itself is not copied in.

5. **Report the queries.** The judge's reply must say that it wrote them.

6. **Finish the draft anyway.** In the draft step, `DIR/proof.md` gets written whether or not extra queries were issued. If they were, they are answered and the judge is invoked once more. The step ends with a rewrite of `DIR/notes.md` and a reply of under 150 words.